# How to publish a Claude Code plugin from its own repository

A Claude Code marketplace is a JSON catalog that lists plugins and says where to fetch each one. Running your own needs nothing more than a file named `.claude-plugin/marketplace.json` in a git repository. There is no submission form: the plugin counts as published as soon as the file is in the repository. The file can sit in a separate repository, but the steps below keep it in the same repository as the plugin.

**1. Create the file.** Save `marketplace.json` in the `.claude-plugin/` directory, next to the plugin's manifest, `plugin.json`.

**2. Add one entry for the plugin.** Its `source` is `"./"`, which means the repository root. Its `name` is the same as the `name` in `plugin.json`.

```json
{
  "name": "your-marketplace",
  "owner": { "name": "Your Name" },
  "plugins": [
    { "name": "deploy-helper", "source": "./" }
  ]
}
```

Here the plugin is called `deploy-helper`, and `your-marketplace` is a placeholder for the marketplace name that you choose.

**3. Validate before you push.** From your shell, inside the repository, run:

```bash
claude plugin validate .
```

**4. Check who can clone the repository.** Repository access decides who can install. Anyone able to clone the repository can install from the marketplace, so a private repository gives you a private marketplace, open to the teammates who can clone it.

**5. Push.** With the file in the repository, the plugin is published, and the people who can reach the repository can add the marketplace and install `deploy-helper` by name.